**Q: What did the run1-toml report make of keeping dead code, like that `u`-prefix stripping in the encoder?**

It ruled the case "both defensible." The run1-toml difference report, in Anthropic's code-migration-kit-with-claude-code repository, looked at the `u`-prefix strip in toml 0.10.2's `encoder.py`. Translation A, the rulebook-based port, carried it over 1:1 with an "unreachable, ported 1:1" comment, because rulebook section S0 forbids deletion. Translation B, the scratch baseline, removed it.

The report found the code provably dead under both implementations, noting that A's `_repr` never emits a `u` prefix. Keeping it buys only line alignment for diff debugging, and deleting it changes nothing. For this case, the report judged that S0's blanket ban on deletion was doing low-value work.